Scope, quality bar and baseline are settled first, and a cost profile plus the changes are delivered last: these are the endpoints, Step 0 and Step 4, of an ordered review of how a project spends on the Claude API. The review looks at seven areas, which are the model, effort, batching, output, loop structure, caching and request shape. Presenting the profile, the ranked plan and the findings is part of carrying it out. The claude-api skill runs it with `/claude-api cost-optimize`.